Proving that a fresh VillageSQL server really works means starting it, connecting, loading a bundled extension and calling one of its functions. Before those steps comes a choice of install path, which may be the installer, Docker or source. For VillageSQL, which is MySQL with extensions, the Claude marketplace plugin VillageSQL Skills covers this whole sequence on the user's machine through its `vsql-install-server` skill.